**Q: My old system prompt says "Do not think, just answer." I figured it's harmless to leave in after moving to Claude Sonnet 5.5 with `between_tools`. Should I keep it as a safety net?**

Delete it. The request setting `thinking: {"type": "between_tools"}` already runs Claude Sonnet 5.5 without up-front thinking, and the prompt line has a cost. Instructions that tell Claude Sonnet 5.5 not to think raise the chance that it writes internal XML tags into the visible output, where your users would see them.

When you migrate to `between_tools` on the Claude API, go through your prompts and take out every instruction of that kind, however it is worded. Send the setting at `high` effort or below, since `xhigh` and `max` reject it.